**Q:** Am I right that the dsar-response access letter tells the requester what was held back, rather than leaving it out silently?

**A:** Yes. In the privacy-legal plugin of Anthropic's claude-for-legal repository, the dsar-response skill's template for answering a Data Subject Access Request (DSAR) includes a part headed "Data we did not include." Each withheld category appears there with the exemption relied on and the reason. The template's own example is "internal security logs — disclosure would compromise security measures". The same part of the letter notes where data about other individuals has been redacted from support correspondence, so the requester can see that those records were edited before being produced.